**When the database or URL behind an MCP server can't be reached**

A malformed connection string or an inaccessible database can prevent a database MCP server from connecting to an agent built with the Claude Agent SDK. An unreachable URL, or a firewall that blocks the connection, does the same to a remote HTTP/SSE server. MCP, the Model Context Protocol, is the standard that links the agent to these external tools. Both kinds of problem are common causes of a server showing `"failed"` as its status.